"Interceptor" and "middleware" refer to one and the same hook in the Anthropic SDK. Its purpose is to intercept and modify the requests that the SDK sends and the responses that it receives. The hook calls developer code at two moments. The first comes before the HTTP client sends the request, and the second comes after the HTTP client has received the response.